**Who decides the next step?**

Two jobs land on a water utility's analysis tool. One is tracing a strange pressure drop, where each finding changes what to examine next. The other is running the same check on every district's meter export and merging the outcomes.

Claude Managed Agents (beta) offers two ways to hand work to other agents, and they differ in who steers. With subagents, the agent assigns tasks, reads each report and chooses the next move itself, which fits the pressure investigation. With a dynamic workflow, Claude writes a program, and that program orchestrates the agents without Claude's direct involvement, passing context and results from one agent to another programmatically. That fits the meter check.

Setting `{"multiagent": {"type": "multiagent_20261001"}}` in the agent's definition enables both by default. That type is unavailable on Amazon Bedrock.